# Troubleshooting: 400 Error After Sending Tool Results to Claude Sonnet 5.5

**Symptom.** A first Claude API request with extended thinking and tools succeeds. The follow-up, which replays the assistant turn and adds a `tool_result`, fails with a 400. In the Python SDK this surfaces as `anthropic.BadRequestError`.

**Cause 1: the signature fails verification.** A thinking block (the content block that holds Claude's reasoning) is signed, and its cryptographic `signature` covers the complete reasoning before any summarizing. A block whose signature does not verify is rejected. Look for code that truncates, rewrites or re-encodes thinking blocks between requests, and send each block back unchanged, signature included.

**Cause 2: something earlier in the conversation was edited.** Claude Sonnet 5.5 ties each thinking block to its conversation prefix, meaning the system prompt, the `tools` array and all messages that came before it. An intact block stops matching once any of those differ. Appending " Thanks!" to the original user message is enough. Compare the failing request with the one that produced the block, and restore whatever changed.

**Why only one account fails.** Enforcement of the prefix rule depends on the account's age. An account created on or after August 31, 2026 receives the 400 by default. An older account gets that enforcement only by opting in through the `thinking-binding-controls-2026-08-01` beta header, so identical code can fail on a new account while an older one shows no such error.

**A fix to avoid.** Stripping thinking blocks from the replayed turn produces a request that the API accepts. The cost is that Claude carries on with the task lacking the reasoning it did before calling the tool. Keep the blocks and repair the history.